All web traffic at an architecture firm leaves through one shared gateway, which cuts any connection after fifteen minutes. A developer lets Claude search the firm's drawing archive and notices that tool calls sometimes end midway.

That gateway is a forward proxy, and the MCP tunnel stack in Claude Enterprise can work through one. Only the stack's connections to Anthropic use it, so `mcp-proxy` traffic to the archive's MCP server does not go that way.

The developer should make two requests of the network team, whatever kind of forward proxy is in place. First, allow the stack's connections to Anthropic. Second, set no time limit and no size limit on the connections of the tunnel client (`tunnel-client`). Closing one of those connections ends the calls on it, which is why the fifteen-minute cutoff has to go for this traffic.